**Q: Doesn't the insurance quote tool in Anthropic's customer support agent guide return a yearly price from just the car's make and model?**

Neither part is right. The one tool defined there for Claude, `get_quote`, returns a per month premium and has five required parameters. `make` and `model` are strings, while `year`, `mileage` and `driver_age` are integers. Its description is "Calculate the insurance quote based on user input. Returned value is per month premium." The full Python definition is:

```python
{
    "name": "get_quote",
    "description": "Calculate the insurance quote based on user input. Returned value is per month premium.",
    "input_schema": {
        "type": "object",
        "properties": {
            "make": {"type": "string", "description": "The make of the vehicle."},
            "model": {"type": "string", "description": "The model of the vehicle."},
            "year": {
                "type": "integer",
                "description": "The year the vehicle was manufactured.",
            },
            "mileage": {
                "type": "integer",
                "description": "The mileage on the vehicle.",
            },
            "driver_age": {
                "type": "integer",
                "description": "The age of the primary driver.",
            },
        },
        "required": ["make", "model", "year", "mileage", "driver_age"],
    },
}
```